Three questions come first when checking a Zoom Rivet app. Is it a server-side Node.js integration that uses `@zoom/rivet`? Which modules does it touch: Chatbot, Team Chat, Meetings, Phone, Accounts, Users or Video SDK? Does it need event receiver mode, API-only mode, or both together? Answering them makes up the opening preflight step, "Confirm Integration Surface," of the Rivet SDK runbook that ships with the Zoom plugin in Anthropic's `anthropics/knowledge-work-plugins` repository.